**Settings file or environment: what goes where for Microsoft Foundry**

A self-hosted Claude Managed Agents server gets its Microsoft Foundry details from two places. The environment provides the credential, which is a Foundry API key or Microsoft Entra ID. The settings file provides the destination. For a hostname such as `my-resource.services.ai.azure.com`, take only the leading part, `my-resource`, which is the resource name. Set `inference.provider` to `foundry` and put that name in `inference.foundry.resource`.